A non-streaming Claude API request sent from the Anthropic C# SDK can time out well before 10 minutes, even though 10 minutes is the general default. The cause is the request's `MaxTokens` setting. Any value under 20,000 shortens the default timeout, and the limit can drop as low as 30 seconds. A request with `MaxTokens = 1024`, for example, falls under that threshold and gets the shorter default.